**`client.UserProfiles.New` and `client.UserProfiles.List` (Go)**

`client.UserProfiles.New` and `client.UserProfiles.List` are the two Anthropic Go SDK (anthropic-sdk-go) methods that work on the path /v1/user_profiles. `New` sends a POST with `anthropic.UserProfileNewParams`, creates a user profile and returns `*anthropic.UserProfile`. `List` sends a GET with `anthropic.UserProfileListParams` and returns `*pagination.PageCursor[anthropic.UserProfile]`. Each takes a context first and returns an `error` as its second value.

```go
// newParams is an anthropic.UserProfileNewParams;
// listParams is an anthropic.UserProfileListParams
profile, err := client.UserProfiles.New(ctx, newParams)
page, err := client.UserProfiles.List(ctx, listParams)
```